A developer's company has zero data retention (ZDR) for Claude Code. She wants the release checklist Claude made to open as a desktop program with its own icon, finds no way to do it, and asks the organization's owner what is needed and whether the existing arrangement extends to it.

The feature is Install as app, a Claude Desktop beta that installs an artifact as an app on a Mac, Windows, or Linux computer. At the beta launch, users in organizations with zero data retention for Claude Code can install apps once an owner turns on two things: Artifacts and Install as app.

The answer to her second question is no. These installed apps aren't covered by zero data retention, even though the organization has ZDR for Claude Code.